Users of a market-research assistant report that its activity panel, which narrated each search step, has gone mostly quiet. No request failed. The only recent change was a move from Claude Opus 5 to Claude Opus 5.6.

This loss can happen with no error. Claude Opus 5, 4.8, 4.7, 4.6, 4.5, 4.1 and Claude Sonnet 5 return all text between tool calls in `text` blocks. Claude Sonnet 5.5 with the `between_tools` thinking type returns a summary in each progress update. Claude Opus 5.6 hides reasoning and progress updates (text between tool calls longer than a sentence or two), because its `thinking` blocks are empty by default.

To refill the panel, the developer requests summaries in the Messages API call and renders non-empty `thinking` blocks:

```json
"thinking": { "type": "adaptive", "display": "summarized" }
```